**Porting my Claude browser driver from Python to TypeScript. I should rename `left_click` to `leftClick`, correct?**

Leave it as `left_click`. In the TypeScript SDK's beta browser toolset, the action methods on a `BetaAbstractBrowserToolset20260801` subclass keep their snake_case names and are declared `protected override async`. The argument order matches Python: a `BetaToolsetCallContext` comes first, and the typed input for that action comes second. `navigate` and `screenshot` follow the same pattern.

```typescript
protected override async left_click(
  ctx: BetaToolsetCallContext,
  input: BetaBrowserLeftClickInput
): Promise<void> {
  await this.backend.click(input.target, input.tab_id);
}
```

```python
def left_click(
    self, context: BetaToolsetCallContext, input: BetaBrowserLeftClickInput
) -> None:
    self.backend.click(input.target, input.tab_id)
```

Here `backend` is your own wrapper around a browser automation library.